**Gmail connector: plan availability**

The Gmail connector, which lets Claude search and act on your email, is offered on every Claude plan: Free, Pro, Max, Ultra, Team and Enterprise. Team and Enterprise plans carry one extra condition. On those two plans, Gmail stays out of your connector list until an Owner or Primary Owner enables it for the organization.